**Replacing `session.jwt_secret` to force a new sign-in**

`session.jwt_secret` is the secret a Claude apps gateway uses to sign session tokens, and replacing it outright is part of making everyone sign in again at once. First revoke refresh tokens in your identity provider (IdP). Then replace the whole `session.jwt_secret` value with a new secret and roll the deployment. This differs from staged rotation, which keeps the old secret in an array so existing sessions stay valid.